**Q: We still have an older service pointed at Claude Opus 3. Did Anthropic ever say anything about phasing it out?**

Yes. Anthropic announced the deprecation of the Claude Opus 3 model on June 30, 2025. That date marks the deprecation announcement, which is a separate event from a retirement. Other Claude models show the difference: the deprecation of Claude 2, Claude 2.1 and Claude Sonnet 3 was announced on January 21, 2025, and those models were retired on July 21, 2025, after which all requests to them return an error. For the Claude Opus 3 service, check the Model deprecations page in the Claude Platform docs for details on that model's status.